**Q: Where do I tell the MCP Inspector whether my server uses the old or the new protocol?**

That choice is the server's protocol era, and every server in the MCP Inspector carries its own. It takes one of three values: `legacy`, `auto` or `modern`. Legacy refers to MCP before the 2026-07-28 revision, modern refers to MCP as of that revision, and `auto` probes for modern first and falls back otherwise.

In the web client, open **Server Settings** and use the Protocol Era selector. If you define servers in a catalog or config file, set the `protocolEra` field on the server:

```json
"protocolEra": "modern"
```

The default is `legacy`.